The header of a bucket's Terraform file holds the apply command that restores lost IAM roles for Enterprise Frontier Safeguards (EFS, beta) customer-owned storage on Amazon S3. If Anthropic's access to the bucket has been removed, run that command again. Do it in the folder you used the first time, and keep the region and values unchanged. When that folder is no longer available to you, contact your Anthropic account team at once.